Someone deploying a legal-research agent has been told to change `server.addr`, the address that the server listens on. She isn't sure how a dotted name maps to YAML, and she also wants to recognize the matching environment variable if a colleague has set it.

Self-hosted Claude Managed Agents uses one rule for each. In the settings file, every dot in a key is a level of nesting, so `server.addr` is the `addr` key in the `server` section:

```yaml
server:
  addr: 0.0.0.0:8400
```

For the environment variable, the name is `CMA_` followed by the key in capitals, with two underscores in place of each dot. That turns `server.addr` into `CMA_SERVER__ADDR`. Single underscores already inside a key stay single, so `server.max_connections` becomes `CMA_SERVER__MAX_CONNECTIONS`. Most settings have such a variable, though some exist only in the file.